`enabled: true` on a `configs` entry is what switches on a web tool in the Claude Managed Agents toolset `agent_toolset_20260401`. Use it on `web_search` when the agent has to find pages and on `web_fetch` when it has to read a URL. This example enables only the reader:

```yaml
configs: [{name: web_fetch, enabled: true}, {name: web_search, enabled: false}]
```

The job should name something that needs the tool. An agent being general-purpose or open-ended does not count, and such an agent keeps both off.